A streaming request whose trace span never finishes points to a stream that was abandoned early. With OpenTelemetry tracing in the Anthropic SDK, only reading to the end or closing the stream completes the span for that request. If a read loop breaks out after the first few events, close the stream at that point. The span that this completes is the SDK's `anthropic.messages.create` span.